**Q: Our team's shared Claude budget hit 100% mid-month. Are we stuck until next month?**

Only if nobody raises it. On Claude Enterprise plans, a pooled group budget (in beta) is one monthly amount shared by a group's members. When it is used up, usage pauses for every member of the group until an admin raises the budget or it resets for the new month.

Once the amount is raised, group members can send messages again right away. A Primary Owner, an Owner, or someone in a custom role with the Billing permission set to "Can manage" can do this in Organization settings > Usage by selecting "Edit limits" in the group's row menu and entering a new amount.